**Consistent recaps across campaign owners**

Leadership gets a uniform ad performance recap from every program when all campaign owners use the same KPI definitions, the same deck template and the same artifact layout. In Claude Cowork those three standards can live inside a single skill that is passed along to teammates. That skill is the Marketing plugin's `/performance-report`, after it has been customized with the team's own practices and then shared.